**Case study: "context anxiety" and a harness fix that expired**

*The problem.* On Claude Sonnet 4.5, Anthropic observed that an agent nearing the end of its context would rush to finish, cutting work short rather than using the room it had left. The pattern is called "context anxiety."

*The fix.* Anthropic added context resets to the harness, the loop and supporting machinery that run a model as an agent. The change baked in an assumption that the model needed help staying coherent near the limit.

*What happened next.* The assumption did not survive the following model. On Claude Opus 4.5 the behavior was gone, and the resets had become mere overhead. Anthropic cites the episode to illustrate its claim that an agent breaks down when the harness does not evolve alongside model intelligence.

*The wider argument.* Anthropic's Applied AI team holds that, for most organizations, maintaining a harness is overhead that does not differentiate their product. Harnesses have to be tuned for certain model behaviors, and primitives such as compaction, tool execution and caching work differently on Claude than on other models.

*How Claude Managed Agents responds.* In this product the harness evolves alongside the model. Users supply the task, the tools and the guardrails, while Anthropic runs the agent on its own infrastructure and handles the agentic loop underneath. That work includes providing an execution environment for calling tools, recovering when something fails, and multi-agent orchestration. Anthropic says this frees teams to concentrate on what will differentiate their agents, namely context management and domain expertise.